A marketing director types "customize this plugin" in Cowork and wonders how Claude decides how much to change. A colleague who asked about a single skill last week had a much narrower session.

The cowork-plugin-customizer skill from Anthropic's knowledge-work-plugins repository defines three modes, chosen by whether the plugin contains `~~`-prefixed placeholders (template values awaiting real ones) and by what the user asked for:

1. **Generic plugin setup:** the plugin contains `~~` placeholders.
2. **Scoped customization:** there are no placeholders, and the user asked to change a specific part, such as the connectors or one skill.
3. **General customization:** there are no placeholders, and the user wants broad changes.

A default rule applies when placeholders exist: Claude uses generic plugin setup unless the user explicitly asks to customize a specific part. The director's broad request therefore means generic setup if placeholders remain, and general customization if none do.